**Where does the helper go on Windows for Claude Code? Our installer defaults to `C:\Program Files (x86)`.**

Change the install location to `C:\Program Files`, because `C:\Program Files (x86)` isn't accepted. This applies when you manage Claude Code in the terminal from the Enterprise Admin Console and want it to run your **Helper script** or **OTLP headers helper script**. Any file that an argument names has to be under `C:\Program Files` as well, and each file must be given by its full path, for example `C:\Program Files\Corp\cred-helper.exe`.

On Windows, Claude Code checks only where the files are located, not who can change them. For that reason, leave the default permissions of `C:\Program Files` in place.